**What is the multiple-choice question Claude Code just showed me?**

*First week with Claude Code. Mid-task, Claude popped up a question with a few options to choose from, and none of them fit what I want. Am I stuck picking one?*

No. That dialog comes from the `AskUserQuestion` tool, which Claude uses to ask multiple-choice questions when it needs a decision from you or a clarification. You can answer in either of two ways: pick one of the listed options, or use the `Other` row and type your own text. When the choices miss what you had in mind, `Other` is the row to use.

By default, the question stays open until you answer it.